**Is Python the only language where Claude can carry on while my slow tool is still running? Our stack is mixed, and every example I've found is Python.**

No. Async tools on the Claude Messages API are supported in Python and in seven more SDKs: TypeScript, C#, Go, Java, PHP, Ruby and Rust. The feature rests on two pieces, and each of those SDKs has both. The first is the wait tool (type `wait_20261101`), which you declare in `tools` and whose calls your application answers. The second is the `status` field on a `tool_result` block: you answer a slow call right away with `status: "running"` and send another result for the same call later. Only the spelling differs. TypeScript and Ruby use literals, while C#, Go, Java, PHP and Rust use types such as `WaitTool20261101`. No beta header is needed.